# Design Note: One Server Name, Different Ownership Markers in the MCP Registry

A listing in the MCP (Model Context Protocol) Registry, currently in preview, involves two names. The server name is the top-level `name` in `server.json`. The package name is the `identifier` inside an entry of the `packages` array. For a server named `io.github.username/email-integration-mcp`, the npm entry carries a different string:

```json
{
  "registryType": "npm",
  "identifier": "@username/email-integration-mcp",
  "version": "1.0.0",
  "transport": {
    "type": "stdio"
  }
}
```

Ownership verification for npm, PyPI and NuGet looks for the server name inside the package. Where it looks depends on the package type.

**npm uses a property.** The Registry reads `mcpName` from `package.json`, as in `"mcpName": "io.github.username/email-integration-mcp"`. The value MUST equal the server name from `server.json`.

**PyPI uses the README.** The Registry searches for `mcp-name: $SERVER_NAME`, where `$SERVER_NAME` is the server name, in the README that PyPI shows as the package description. A comment may hide it:

```markdown
<!-- mcp-name: io.github.username/database-query-mcp -->
```

**NuGet also uses the README.** The same kind of string is expected there, and it may likewise sit in a comment:

```markdown
<!-- mcp-name: io.github.username/azure-devops-mcp -->
```

For both README-based types, the `$SERVER_NAME` portion MUST match the server name from `server.json`. The spelling of the marker differs by location: `mcpName` is the JSON property for npm, and `mcp-name:` is the text token for PyPI and NuGet. In all three cases the marker holds the server name, not the package identifier.